The claude.ai audit log export is its own feature, not a part of Anthropic's Compliance API. You find it under **Organization settings** on the Data and privacy page, at https://claude.ai/admin-settings/data-privacy-controls. Owners and primary owners use it to download organization events as a CSV file. It is significantly narrower than the Compliance API, which Anthropic advises standardizing on for ongoing programmatic use.